**Availability of refusal categories**

Refusal categories label requests that Claude declines.

Supported models:
- Claude Fable 5.2, 5.1 and 5
- Claude Mythos 5.2, 5.1 and 5
- Claude Opus 5.6, 5.5 and 5
- Claude Sonnet 5.6 and 5.5
- Claude Haiku 5.5

Platforms, all stable:
- Claude API
- Amazon Bedrock
- Amazon Bedrock (bedrock-runtime)
- Claude Platform on AWS
- Claude Models on Google Cloud (Anthropic managed)
- Claude Models on Google Cloud (Google managed)
- Microsoft Foundry